FDA-regulated clinical studies conducted worldwide are recorded in an NIH/NLM registry, and according to the Clinical Trials Connector listing on claude.com, that registry is ClinicalTrials.gov. The listing uses this wording to explain which data source the connector opens to Claude, so the registry it names is the one Claude can reach once the connector is in use.